A city parks department publishes opening hours at `example.com`, trail maps at `maps.example.com` and events at `www.example.com`. The developer of a visitor-guide agent tries one entry, then another, and each time some pages stay unreachable.

Host matching in `allowed_hosts`, the opt-in list for `limited` networking in Claude Managed Agents environments, is strict. A bare `example.com` matches exactly that host, so `www.example.com` and `maps.example.com` are excluded. The wildcard `*.example.com` does the reverse: every subdomain matches, while `example.com` itself does not. Covering the whole department takes both forms:

```json
{
  "networking": {
    "type": "limited",
    "allowed_hosts": ["example.com", "*.example.com"]
  }
}
```

The list applies to the sandbox and to `web_search` and `web_fetch`. For those web tools, the sites should be listed in the tool's `allowed_domains` too.